An engineering manager has a plugin catalog in a public repository on github.com. Developers add it without trouble by running `/plugin marketplace add your-org/your-marketplace` in Claude Code, so he assumes he can hand the same repository to the whole company from the claude.ai admin pages.

That route is organization sync, available on Team and Enterprise plans through the **Marketplaces** tab or page in **Organization settings**, and it applies tighter rules than the add command does. On github.com and gitlab.com, the marketplace repository has to be private or internal, so his public one does not qualify. Sync also accepts only some plugin source types, the kinds of location that each `marketplace.json` entry is fetched from. Before syncing, he needs a private or internal repository and should confirm that each entry uses an accepted source type.